Everything about the request looked fine to the developer of a knitting-pattern generator: an acceptable address, accepted notification types, and no earlier registrations using up a quota. Anthropic still answered `400` when she tried to register a place for alerts.

One cause of that status lies outside the request body. Organization webhook endpoints, the URLs that receive events about an organization, are stored in the organization's default workspace. If the organization has no default workspace, requests to `/v1/organizations/webhooks` return a `400`. This applies to the beta feature on the Claude API's Admin API, called with the `anthropic-beta: webhooks-2026-10-07` header.

After ruling out a `url` that breaks the field's rules, a missing or unaccepted entry in `enabled_events`, and the 32-endpoint limit, she should check whether the organization has a default workspace. Editing the payload won't clear that case.